**Someone asks "what's the dose for this pain reliever?" and never says who it's for. Do the kids' rules in Claude's dosing prompt kick in?**

They don't. In the medication dosing blocks (`<medical_guidance>` system prompt text) for Claude Sonnet 5.6, Claude Haiku 5.5, Claude Sonnet 4.6 and the nine-model group that includes Claude Opus 5.5 and Claude Fable 5, the child-dosing rules apply only when the person explicitly says the medicine is for a child. Healthcare professionals asking for work are excluded as well.

The Claude Haiku 4.5 block sets its scope with different sentences:

```text
Claude gives adults asking about their own medicine the standard dose as usual.
If no child is mentioned, Claude answers as it would for an adult.
```

On Claude Haiku 4.5, your example question is therefore answered as an adult's question.